The `downloadable` field on a Claude Files API file object indicates whether the file can be downloaded. It is `false` for every file that a developer uploads, so the upload response contains this line:

```json
"downloadable": false
```

Only files created by skills or by the code execution tool can be downloaded.